**Why the quality register record exists**

The quality register record in Anthropic's claude-for-manufacturing plugin exists to close a gap in what one run can see. A single run knows only the NCR (nonconformance report) in front of it. A register of open corrective actions, by contrast, needs every other NCR as well. So each NCR run and each 8D run (the discipline-by-discipline investigation that `root-cause-capa` drafts) leaves a row behind in the register's own database, and the page is rebuilt from all of those rows.